**Q: Claude Code's screen reader mode turns menus into numbered lists, so for a yes-or-no question I type 1 or 2, right?**

Yes-or-no prompts work differently. In screen reader mode, the opt-in plain-text interface of Claude Code, they ask for a typed answer instead of showing a two-option menu. Type `y` or `n` and press Enter. The full words `yes` and `no` are accepted too. Numbers apply to menus that you'd otherwise move through with the arrow keys, which Claude Code announces as numbered lines followed by a `Select with numbers` prompt.